**My teammate and I have different database permissions. If we both ask @Claude in the same Slack channel to query it, do we get different access?**

Not through the channel's connection, no. In a Slack channel, Claude Tag doesn't borrow the identity of the person asking. It has credentials of its own: service accounts that an admin provisions. A query against a service connected to the channel runs with those channel credentials whoever sent the request, so you and your teammate reach the database with the same access. The exception is personal connectors: for your own requests, Claude Tag can also use the connectors on your claude.ai account in the channel, after you allow it.